**`tool_use` blocks: a Claude response can hold more than one**

A `tool_use` block is the content item through which Claude requests a tool run, giving the tool's name, a unique `id` and the structured `input`. When `claude-opus-5-6` has multiple calls to make that are independent of each other, it might place several of these blocks in one Claude API response. An agentic loop therefore has to walk the whole of `response.content` instead of stopping at the first match, as in this Python line.

```python
calls = [block for block in response.content if block.type == "tool_use"]
```